The Monthly Metrics Review is a 30-60 minute session for the product team and key stakeholders, according to the metrics-review skill in Anthropic's product-management plugin. Attendees go through the full scorecard of L1 metrics (product health indicators) with month-over-month trends and check progress against quarterly OKR (Objectives and Key Results) targets. They also look at cohort analysis, feature adoption for recent launches, and segment analysis. The session's action is to identify 1-3 areas to investigate or invest in, and to update priorities if the metrics reveal new information.